Hour 20, minute 0, day-of-week 5 is written in cron as `"0 20 * * 5"`. Paired with the timezone `"America/New_York"`, that expression can drive a Claude Managed Agents agent once a week. In Python, both values go in the `schedule` argument of the beta method `client.beta.deployments.create`, alongside the IDs of an agent and an environment created earlier:

```python
deployment = client.beta.deployments.create(
    name="Weekly compliance scan",
    agent=agent.id,
    environment_id=environment.id,
    initial_events=[{"type": "user.message", "content": [{"type": "text", "text": "Run the weekly compliance scan."}]}],
    schedule={"type": "cron", "expression": "0 20 * * 5", "timezone": "America/New_York"},
)
```

The result is a scheduled deployment.